# How to ask Claude something without leaving your current app

Quick entry is a compact window in the Claude desktop app that opens on top of the app you are using. The ways to reach it depend on your operating system.

**To type a question**

1. On a Mac, double-tap Option. On Windows or Linux (beta), use the shortcut you set in Settings.
2. Type your question in the window that appears.

**To use the mouse instead**

Click the Claude icon in the menu bar on a Mac or in the system tray on Windows. The Menu bar or System tray setting in Settings turns that icon on or off.

**To speak (Mac)**

1. Turn the feature on in Settings.
2. Press Caps Lock and talk.
3. Press Caps Lock a second time when you have finished.

Voice and dictation also work on the web and on your phone. The exception on the desktop is Linux, where dictation isn't available yet.

**To show Claude your screen (Mac)**

1. The first time, choose **Turn on screenshots**.
2. Hover over a window to send a screenshot of that window, or drag to capture just part of the screen.
3. Ask about what you captured. A dashboard pairs well with "What do these numbers mean, and which one should I keep an eye on?" and a message pairs well with "Help me word a reply to this message."

**To attach a file**

Drag the file onto the Claude app icon, or open the file with Claude.